**Managing Zoom users and groups through SCIM**

Eleven Zoom SCIM endpoints appear in the Zoom plugin's `granular-scopes.md` reference (anthropics/knowledge-work-plugins): five for groups and six for users. Whether an integration only lists groups, fetches a single user, deactivates a user or deletes a group, the table gives the same answer. Create and update operations on both resource types follow suit. According to that reference, the scope in every row is:

```
scim2:admin
```